**When to skip the running result and answer once**

Most slow custom tools on the Claude API can be answered immediately with `"status": "running"` and completed later, using whatever `content` an ordinary tool result allows. One kind of output demands a different approach: let the tool finish, then send everything in a single final result, with no earlier result for that call. That applies when the output contains `tool_reference` blocks, which are not permitted in running or late results.